Marcus, an engineer at a company on Claude's Enterprise plan, opens claude.ai and sees a notice that something a teammate shared with him is already active. He never switched it on, and he prefers to write status updates his own way.

The shared item is a skill, a directory of instructions, scripts, and resources that Claude loads when a task matches its description. On an Enterprise plan, a skill that someone shares with you can arrive turned on, and a notice in claude.ai says so. To keep Claude from using it, Marcus opens the skill and turns off the switch at the top of its page. If the page has no switch, he turns the skill off from its menu. Shared skills aren't reviewed by Anthropic, so he should read the `SKILL.md` and files before deciding to use it.